In the Python SDK, `project_tag_keys.list()` under `client.beta.organization.apps` fetches a Claude Enterprise organization's active tag keys, the categories used by project tags (beta), with the newest first. A `for` loop walks the results:

```python
client = anthropic.Anthropic()

for tag_key in client.beta.organization.apps.project_tag_keys.list():
    print(f"{tag_key.key}: {tag_key.id}")
```

Here the client reads the Admin API key from the `ANTHROPIC_API_KEY` environment variable.